A budget officer at a state transportation department has to sign off on a rollout of Anthropic's federally authorized assistant. She wants to know whether administrators can limit spending, give different staff different kinds of seats, and see a record of what happened, or whether those controls belong only to the commercial business plan.

Claude for Government, Anthropic's FedRAMP High product (FedRAMP certifies cloud services), has its own admin portal. Anthropic lists five things in it: SSO (single sign-on), SCIM (a standard for provisioning user accounts), seat tiers, spend caps and an audit log. Spend caps answer her question about limits, seat tiers cover the different kinds of seats, and the audit log supplies the record. For setup details, Anthropic points to the Claude for Government administrator guide or its Sales team.